`content_redaction_enabled` is a Boolean in the response of the Compliance API's `GET /v1/compliance/organizations/{organization_id}/settings` that reports whether content redaction applies to the organization. A true value does not mean that Claude removes sensitive data from conversations. Admins cannot change the setting directly, since it depends on arrangements with Anthropic, such as the HIPAA configuration or organization-wide zero data retention.